A Slack workspace admin at a retail chain wants to know how many tokens one store manager's use of Claude in Slack consumed, limited to direct messages and scheduled work. Filtering by the manager's claude.ai user ID was his first idea.

Claude in Slack usage appears as Claude Tag on the Claude API's beta endpoint `GET /v1/organizations/analytics/usage`. `claude_tag_user_ids[]` takes Slack user IDs such as `U0123ABCDEF`, not claude.ai user IDs; it never matches usage that is not Claude Tag or that is not attributed to a single user. `claude_tag_categories[]` filters by spend category: `dm`, `engaged`, `monitoring`, `proactive` or `scheduled`. Usage with no category never matches.

```
GET /v1/organizations/analytics/usage?starting_at=2026-03-01T00:00:00Z&claude_tag_user_ids[]=U0123ABCDEF&claude_tag_categories[]=dm&claude_tag_categories[]=scheduled&group_by[]=claude_tag_category
```

The request needs a `read:analytics` or Admin API key; organizations with HIPAA readiness enabled get a 400.